# Upgrade note: what to audit before adopting `ant` 2.17.0

In the Anthropic CLI (`ant`), a profile is a named set of stored settings and tokens. A request can name one with the `--profile <name>` flag or the `ANTHROPIC_PROFILE` environment variable. From version 2.17.0 the two are not interchangeable.

| Set in the environment | With `--profile <name>` | With `ANTHROPIC_PROFILE` |
|---|---|---|
| `ANTHROPIC_API_KEY` | ignored | still wins |
| `ANTHROPIC_AUTH_TOKEN` | ignored | still wins |
| `ANTHROPIC_BASE_URL` | ignored | still wins |

Search your scripts for these four patterns.

**`--profile` together with a custom host.** `ant` offers two ways to override the host: the `ANTHROPIC_BASE_URL` variable and the `--base-url` flag. A script that exports the variable and also passes `--profile staging` does not get the variable's host on 2.17.0 or later.

**`--profile` naming something absent.** If the named profile does not exist or is not logged in, the request fails on 2.17.0 or later, even when `ANTHROPIC_API_KEY` is exported. Passing a credential through `--api-key-stdin` or `--auth-token-stdin` avoids that failure.

**`ANTHROPIC_PROFILE` used to escape an exported key.** This line still authenticates with `ANTHROPIC_API_KEY` when that variable is set:

```sh
ANTHROPIC_PROFILE=staging ant models list
```

Use the flag if the profile must take priority, or unset the key.

**`--profile` on a worker.** `ant beta:worker` ignores `--profile`, so the flag behavior in the table does not apply to that command.